Set up folder access and connectors, delegate a first task, and look over Claude's plan before anything on the machine is changed: these three activities are what a newcomer learns first in Claude Cowork. They match how the product operates, since Cowork has Claude carry out complete tasks directly with the files on a person's computer, with connected tools, and with the browser.